A Claude Tag admin (an Enterprise plan member holding the **Claude Tag Admin** permission) adds a colleague as a Slack channel's manager, and the colleague appears in the list as **Not in effect**. The addition succeeded, but the colleague wasn't moved to the **Custom roles** level, and the status stays until the level is changed on the Members page. One cause lies in the admin's own role: making that move requires **User Management** to be set to **Can manage**.